**Claude Opus 5.6, Sonnet 5.6 and Mythos Preview: output limits**

Claude Opus 5.6, Claude Sonnet 5.6 and Claude Mythos Preview each have a maximum of 128K output tokens in the Claude API. Extended output, the beta that raises the maximum in batches, is not available for these three. A 128K maximum also applies to Claude Fable 5, Fable 5.1, Fable 5.2, Mythos 5, Mythos 5.1 and Mythos 5.2, and no batches beta ceiling is listed for those six.